**Q: Is there a quick test for when something deserves to become a Claude Code skill?**

Repetition is the test. When you notice that you keep explaining the same thing to Claude, write that explanation down as a skill, which is a `SKILL.md` markdown file with a name, a description and the instructions. Look back over your recent Claude Code sessions for things you typed more than once. Perhaps you described the structure you want for PR feedback at each review, or reminded Claude of your commit message format at each commit. Either one qualifies. After it is written as a skill, Claude applies it automatically whenever the task comes up.